**Optional browser members fall into two pairs**

The optional members of the Claude API's browser use tool all default to `"enabled": false`, but not for one shared reason:

- `javascript_exec` and `file_upload` extend what a manipulated page could get Claude to do.
- `read_console` and `read_network` extend how much page-controlled content reaches Claude, and they depend on logs that not every browser automation stack can supply.

The remaining 27 members of `browser_toolset_20260801` are on unless you disable them.